**KYC Screener: three-tier isolation**

The KYC Screener managed-agent template, part of Anthropic's `anthropics/financial-services` repository, treats onboarding documents as untrusted. Its security design is three-tier isolation. The tiers are `doc-reader`, `rules-engine` / Orchestrator, and `escalator`. Of these, `doc-reader` alone touches the untrusted documents; the `rules-engine` / Orchestrator tier and `escalator` do not.